Four operations on a fax outbox have their own tools in a Claude marketplace plugin, as the tool names show. Listing is `list-outbox-faxes`, getting one fax is `get-outbox-fax`, deleting one is `delete-outbox-fax`, and updating in bulk is `bulk-update-outbox-faxes`. This set of four belongs to Fax.Plus, the plugin that lets users send and receive faxes from Claude.